Measuring the value of a skill's usage when much of it falls under seat allowances calls for a figure that ignores funding, since `estimated_overage_spend` allocates $0 to seat-covered usage. Such a figure prices attributed Claude Code, Cowork and Office Agent requests at rate-card prices with no discount applied. For that reason it will not reconcile with billed spend or the organization's spend reports. Its name is `attributed_list_price`, a field of Get Skill Usage (`GET /v1/organizations/analytics/skills`), the beta Claude API endpoint open to Claude Enterprise plans through the `read:analytics` scope.